**Worked example: one message through the Claude Code fakechat channel**

A developer wants to watch a channel, meaning an MCP server that pushes events into an open Claude Code session, before wiring up Telegram, Discord, or iMessage. She uses fakechat, the officially supported demo channel, which hosts a browser chat on localhost and has no credentials or outside service to set up. Channels are in research preview; she has Bun installed and signs in with an individual claude.ai account.

At the Claude Code prompt she installs the plugin:

```text
/plugin install fakechat@claude-plugins-official
```

She exits and relaunches with the plugin enabled:

```bash
claude --channels plugin:fakechat@claude-plugins-official
```

The fakechat server starts on its own. On the startup screen, a channels notice states that messages from `plugin:fakechat@claude-plugins-official` inject directly in this session. She looks just below it, where a warning naming the problem would appear if the plugin were missing or not on the approved allowlist, and finds none.

In the chat UI at `http://localhost:8787` she types:

```text
what's in my working directory?
```

That message now has two representations. Her terminal displays an inbound channel line:

```text
← fakechat · web: what's in my working directory?
```

The model receives it as an event tagged with the plugin's scoped server name, `<channel source="plugin:fakechat:fakechat">`. Claude does the work and calls fakechat's `reply` tool. Claude Code may ask permission for this first reply, and she approves it when it does. The answer appears in the browser.